**Design note: syncing team notes into a memory store on Amazon Bedrock**

*Goal.* A small service copies text notes into a memory store through the beta Create a Memory endpoint of the Claude API on Amazon Bedrock. Each note becomes one memory, a text document at a path inside the store.

*Configuration.* The service keeps one setting for its destination, the store's ID. This `memstore_...` string goes into the `memory_store_id` path parameter of each create request and identifies the store in which the memory is made.

*Deriving paths from note titles.* Titles are typed by people, so the service cleans them before building `path`. It removes control characters, format characters, U+2028 (line separator) and U+2029 (paragraph separator), none of which a path may contain. It then converts the result to Unicode Normalization Form C, the form that the endpoint requires. Last, it measures the length in bytes, because the ceiling is 1,024 bytes; the schema gives minLength 2 and maxLength 1024.

*Keying the local index.* The index maps each note to the memory's ID and treats the path as a changeable attribute. Retrieve, update and delete operations all take the ID, and the ID survives a change of path. A renamed note therefore keeps its index entry.

*Periodic export.* A nightly job lists the store's memories together with their text, which requires setting the `view` query parameter to `full`. A list operation with `view=full` yields at most 20 items per page, so exporting 200 memories takes at least 10 pages, and the job is written to handle many pages.